Once the self-hosted Claude Managed Agents Docker Compose stack has been restarted with the mock sign-in provider, which lets you try the console with throwaway data, `compose.config.yaml` is the wrong place to adjust the server. A settings change in this mode has two parts: an edit and a restart of the server container with `docker compose restart cma-server`, done in that order. The file to edit is `compose.config.oidc.yaml`.